**Dispatch to Claude Code self-hosted environments**

Dispatch has no per-environment access control. Any member of the Anthropic organization can send a session to any of its environments. If an Owner routes Claude Tag channels to an environment, anyone admitted by the Claude Tag access setting can start channel sessions there; by default that is anyone in the connected Slack workspace, with or without a Claude account. Place on a runner host only data and credentials that all of these people are allowed to read. Self-hosted environments are in public beta on Team and Enterprise plans.